**One of my users gets "couldn't sign in to your model provider" on an SSH host. I remember this card saying "to AWS". Is it a different error?**

It's the same card. Earlier versions of Claude Desktop ended it with `to AWS`, and it now reads `Claude Code on <host> couldn't sign in to your model provider`. In an SSH remote session, it means either that Claude Code got no working credentials from the host's AWS or Google sign-in, or that the provider refused the request. Work through these steps:

1. Open a terminal on the host and confirm that the AWS profile or the Google credentials file exists and has permission for your provider.
2. Sign in to AWS or Google again on the host.
3. Ask the user to select **Try again**.